**Public reachability check for Claude connectors**

The public reachability check confirms that a Model Context Protocol (MCP) server used as a Claude connector answers requests from the public internet. It is the second step of the connector diagnostic checklist. From a public network, request the MCP endpoint:

```bash
curl -i https://your-server.example.com/your-mcp-path
```

The server needs to return a response. A `401` or a `405` status is fine and passes the check. A timeout or a refused connection fails it.